**`forceLoginMethod` and `forceLoginGatewayUrl` in Claude Code**

`forceLoginMethod` and `forceLoginGatewayUrl` are managed settings, meaning values an administrator deploys to a developer's machine. They direct Claude Code's `/login` command to the organization's Claude apps gateway. When a machine lacks them, `/login` opens the standard account picker and the **Cloud gateway** screen never appears. The administrator corrects this by deploying the managed settings file to that device.